Does appending a system instruction in the middle of a Claude conversation cause anything to be saved on the server? After the response, nothing is stored server-side. The appended `{"role": "system"}` entry is a matter of how the Messages API request is shaped, and it follows the standard inference path. The feature, mid-conversation system messages, is eligible for zero data retention (ZDR), with the caveat that Covered Models are subject to restrictions.